**I like to see the tool surface before I install anything. What does the Idiolect plugin actually expose to Claude?**

The Claude marketplace listing for Idiolect shows four tools:

- `get_my_voice`
- `score_voice`
- `rewrite_in_voice`
- `draft_in_voice`

Idiolect is a plugin that makes Claude write in the user's real writing voice, based on a portable profile built from a few things the user has written. The listing says that the plugin returns drafts and rewrites in that voice and scores each one on LUAR, a voice-fidelity metric. The tools appear in the listing by name only, in the order shown above.